**Are `Tunnel not found` and `Each tunnel has its own domain` basically one MCP tunnel setup error? My notes lump them together.**

They share a first step and then diverge. For both, open the tunnel's page from **Organization settings > Tunnels** in claude.ai (an Owner has access) and compare it with your Claude Enterprise install.

For 404 with `Tunnel not found`, compare the tunnel ID and correct yours if it differs. If the IDs match, the setup token belongs to another tunnel, so run setup with a new token.

For `Each tunnel has its own domain`, compare both the tunnel ID and the domain, and correct the wrong one. If both match, setup stored a wrong value, so follow the procedure for correcting the wrong tunnel domain or ID.